**Q: Claude API vault credentials: is the credential ID enough to fetch one?**

No, the request needs two IDs. The beta Retrieve a Credential endpoint of the Claude API has two path parameters, and both are strings:

- `vault_id` identifies the vault that contains the credential.
- `credential_id` is the unique identifier of the credential you want.

Both go in the URL path, with the vault first:

```
GET /v1/vaults/{vault_id}/credentials/{credential_id}
```

As an illustration, a credential with the ID `vcrd_011CZkZEMt8gZan2iYPQfSkw` stored in the vault `vlt_011CZkZDLs7fYzm1hXNPeRjv` is fetched from this path:

```
/v1/vaults/vlt_011CZkZDLs7fYzm1hXNPeRjv/credentials/vcrd_011CZkZEMt8gZan2iYPQfSkw
```